An online bookshop's operations manager, Gwen, has connected Claude Code to outside servers that manage the shop's catalog. Some of their tools can remove records, and she wants a safety check before any removal goes through.

Those servers use MCP, the Model Context Protocol. The hook patterns reference of plugin-dev, a plugin in Anthropic's anthropics/claude-plugins-official repository, offers an MCP Tool Monitoring pattern for protecting against destructive MCP operations. It is a prompt-based hook, written as instructions, on the `PreToolUse` event, with the matcher pattern `mcp__.*__delete.*`:

```json
{
  "PreToolUse": [
    {
      "matcher": "mcp__.*__delete.*",
      "hooks": [
        {
          "type": "prompt",
          "prompt": "Deletion operation detected. Verify: Is this deletion intentional? Can it be undone? Are there backups? Return 'approve' only if safe."
        }
      ]
    }
  ]
}
```

The prompt poses three questions: whether the deletion is intentional, whether it can be undone and whether backups exist. It then says to return 'approve' only if the operation is safe.